**Q: Claude's first diligence summary was decent, but it doesn't look like ours, and I can't tell which findings are shaky. How do I fix both?**

For the format, give Claude Cowork an example to match. Drop a prior diligence summary that you like into the working folder you added for the deal, and Claude follows its structure and headings.

For the shaky findings, add this line to your prompt:

```
flag anything you're not confident about
```

Claude then marks the entries it is unsure of, which tells you which ones to verify first against the data room documents.